**Q: I'm new at a company that manages our Claude Code settings. I ran `claude update` and it never asked me to consent to anything, but a consent prompt showed up the next time I opened Claude Code. Is that normal?**

Yes. Claude Code 2.1.246 (August 25, 2026) changed both `claude install` and `claude update` to defer a pending managed-settings consent prompt. Managed settings are the ones your organization's administrator sets for Claude Code. Before the change, these two commands could prompt you in the middle of running. With the change, a pending prompt waits for the next interactive session. The prompt is postponed and not removed, which is why you saw it when you next opened Claude Code.